**Q: Does each developer have to set up the same Claude Code hooks by hand? We're eight people, and I'm dreading keeping everyone in sync.**

No manual copying is needed. Hooks are commands that Claude Code runs at specific points in its lifecycle, and the ones you configure in `.claude/settings.json` are project-level. That file can be checked into your repo like any other.

Once it is committed, the whole team gets the same hooks automatically. If you add an auto-formatting hook or a hook that blocks commits to main in `.claude/settings.json`, your teammates get it through the repo. Anyone can run `/hooks` inside Claude Code to view a read-only list of the configured hooks.